# A Conversation About Swapping the Model Name and Nothing Else

*Two developers discuss moving a Claude support agent from Claude Opus 4.8 to Claude Opus 5.*

**Noor:** I want a better cost position. Do I tune effort or change models?

**Dev:** Since your model has a newer version, test that upgrade first. An effort sweep, where you compare effort levels on your current model, is the starting point when there is no newer version. Those are two of the levers for trading cost against intelligence on one model. The others are re-running failures at a higher setting, budgets and caps, and an elapsed-time clock.

**Noor:** Then I change the model and keep the prompt.

**Dev:** That can make things pricier. In Anthropic's support-desk evaluation, prompts written for Claude Opus 4.8 cost more per ticket on Claude Opus 5, and accuracy didn't move.

**Noor:** Why would a working prompt get more expensive?

**Dev:** Model generations respond differently to the same wording, so prompts gather text meant for models you've dropped. Run `/claude-api prompt-audit` in Claude Code to see it. In the support-desk example aimed at Claude Opus 5, the audit found a mandatory 6-step procedure paired with "investigate fully even when the ticket looks simple." Together they forced four tool calls on a "where's my package" ticket.

**Noor:** Mine has a `<scratchpad>` block and says "reason step by step."

**Dev:** The example flagged exactly that. Its verdict was that this is now a request parameter, not prose, and that the scaffold fights the model where it should steer it.

**Noor:** Is one audit enough?

**Dev:** Do it now against the model you run, then at each later model change. It cuts spend at no cost to quality. Check your tool descriptions and skills as well, since the same stale patterns tend to show up there.